The `outputs` array of a Claude Managed Agents dream (`Outputs` in the C# and Go SDKs) carries the ID of the output memory store, the new store that the dream produces. Dreams are asynchronous memory-reorganizing jobs in research preview on the Claude API. The ID shows up shortly after the dream's status becomes `running`, once the workflow has cloned the input store. For a brief period, then, a `running` dream can report an empty `outputs` array.